A retired teacher named Osei is writing a one-page handout for his library's technology club, where several members use Claude Free. He wants to tell them which uses of their whereabouts they can switch off and which they cannot.

Anthropic's consumer products, such as Claude Free, Pro and Max, use location data in two ways, so the handout needs two lines. The first is optional collection for product features, such as getting local results from web search. A member can disable this from the privacy dashboard, while location access for the mobile app and the browser extension is managed at the device level. The second is mandatory collection for platform security and anti-abuse, in which Anthropic infers a country/region-level location. That second use has no off switch, and Osei should say so plainly so that nobody goes hunting for one.